`"external_key_deleted"` is the `type` value in a successful response from the Claude API's Delete External Key endpoint, a beta organization call. The response has HTTP status 200, and its `external_key_id` field holds the ID of the External Key that was deleted. A deprecated `id` field repeats that ID.

```json
{
  "id": "ekey_01AbCdEfGhIjKlMnOpQrStUv",
  "external_key_id": "ekey_01AbCdEfGhIjKlMnOpQrStUv",
  "type": "external_key_deleted"
}
```